Someone presenting a workshop needs to know what to say on each slide and how to pace the session. In the AI Fluency for pK-12 Train the Trainer kit from Claude Academy, that help is found by toggling on the speaker notes inside the workshop deck. Those notes hold slide-by-slide talking points and timing, and they are what the kit calls its facilitator guide.